A baking blogger built an ingredient converter as an artifact in a Claude chat. She has been pasting screenshots of it into posts, but wants readers to have it right on her two websites.

A published chat artifact can be embedded in another website. Publishing applies to legacy artifacts, which are made in a chat and show a "Publish" button on Free, Pro, Max, and Ultra plans. She clicks "Publish" first, then "Get embed code" to get code she can paste into her pages.

In the Allowed domains field, she enters the websites that can embed the artifact, separated by commas, so both of her sites go in that one field. Published chat artifacts can be viewed and used without a Claude account, with sign-up requested only for features that use Claude.